**Why a menu appears when you hit a usage limit in Claude Code**

If you are working at your own terminal, reach a claude.ai usage limit, and see a menu of options you didn't ask for, Claude Code opened it automatically. It is the same menu that `/rate-limit-options` displays for claude.ai subscribers. Its choices are to add usage credits, upgrade the plan, or, from v2.1.234, wait and continue automatically when the limit resets.